**Tool-call explanations are ordinary assistant text**

The explanatory text that Claude writes around a tool call in the Messages API has no fixed format. Its phrasing and approach can differ between responses, so application code should process it like any other assistant-generated text and avoid depending on particular formatting conventions. Developers who want influence over its style and content have two levers: the system prompt, and `<examples>` provided in their prompts.